**Single-record and bulk tools in the Greenhouse MCP server: a comparison**

The official Greenhouse MCP server, which connects Claude to a Greenhouse recruiting workspace, exposes its actions as named tools. The names below are a selection from its Claude marketplace listing. Those with the prefix `bulk_` can be set beside those without it.

| Kind | Tools |
|---|---|
| Single-record actions | `activate_user`, `add_candidate_note`, `anonymize_candidate`, `convert_prospect_to_candidate`, `create_application`, `create_applied_candidate_tag`, `create_approval_flow`, `create_attachment`, `create_blocked_spam_source` |
| Bulk creation | `bulk_create_candidates`, `bulk_create_jobs`, `bulk_create_openings`, `bulk_create_users`, `bulk_create_custom_field_options`, `bulk_create_blocked_spam_sources` |
| Bulk updates | `bulk_update_users`, `bulk_update_departments`, `bulk_update_offices`, `bulk_update_openings`, `bulk_update_custom_field_options`, `bulk_update_blocked_spam_sources` |
| Bulk user management | `bulk_activate_users`, `bulk_deactivate_users`, `bulk_revoke_permissions_users` |

Two actions in this selection exist in both a single and a bulk form. User activation has `activate_user` alongside `bulk_activate_users`, and creating blocked spam sources has `create_blocked_spam_source` alongside `bulk_create_blocked_spam_sources`.

Four kinds of record have both a bulk create tool and a bulk update tool here: users, openings, custom field options and blocked spam sources. Candidates and jobs appear among the bulk creation tools, while departments and offices appear among the bulk update tools.

Users have the widest bulk coverage in the selection, with five tools for creating, updating, activating, deactivating and revoking permissions. The single-record tools span several areas of recruiting work, from candidate notes, tags and attachments to applications, prospect conversion and approval flows.